**Avoiding dropped sessions when an environment key is revoked**

A `401` error followed by an abandoned session is what happens when a self-hosted Claude Managed Agents worker keeps using an environment key that has been revoked. Ordering prevents it: every process that polls the server must be on the replacement key before the earlier one is revoked. Switching a process takes two actions. Put the new key in its `ANTHROPIC_ENVIRONMENT_KEY` variable, and then restart the process.